The signing key of a self-hosted Claude Managed Agents deployment gets replaced during an upgrade under one condition: the deployment's encryption key was rotated at some point because it might have leaked. When that condition holds, the replacement has a fixed place in the sequence. It comes after the encrypted database backup is made and before the new release is started. The instruction covers both Kubernetes and Docker Compose deployments.